`useAutoModeDuringPlan` is a Boolean Claude Code setting that chooses whether the auto mode classifier reviews shell commands in plan mode. In `/config` it appears as **Use auto mode during plan**. The default is `true`, which behaves the same as leaving the key unset: when auto mode is available, the classifier can review shell commands during planning. With `false`, every command outside the built-in read-only set produces a permission prompt.

```json
{
  "useAutoModeDuringPlan": false
}
```